In a C# admin tool, a developer at a construction-bidding software firm is writing the step that creates the workspace for customer traffic. She has registered the firm's storage bucket and wants the data to land there, but the request has two storage fields and she is unsure whether to fill one or both.

For an Enterprise Frontier Safeguards (EFS) workspace created with Anthropic's Admin API, both are set to the firm's bucket. The fields are `safeguards_storage` and `transcripts_storage`. In C# and Go they're `SafeguardsStorage` and `TranscriptsStorage`; in Java and PHP they're `safeguardsStorage` and `transcriptsStorage`. She should name one and the same bucket in each. When the two fields point at different buckets, Transcripts (readable copies of prompts and responses) and Safety Cases might not arrive. If the request returns `baa_confirmation_required`, the workspace gets created in the Claude Console instead.